The metrics-review skill in Anthropic's product-management plugin holds that metrics reviews should drive decisions. Its test of value is stated plainly: "If the review does not lead to at least one action, it was not useful." When a metric is missing its target, the skill tells Claude not to stop at reporting the miss but to recommend what to do about it.